`sandbox.allowNewRepositories` is a field that version 0.3.346 of the Claude Agent SDK for TypeScript added to the `Settings` type. It concerns commands that run inside the sandbox. On macOS, the setting lets those sandboxed commands clone git repositories or create new ones in the working directory. The release note described this behavior for macOS only.